**Letting members publish plugins with no reviewer in Claude**

Members of a Claude Team or Enterprise organization can be allowed to put their plugins in the organization's library with no reviewer approving each one. Skipping review doesn't always mean the plugin appears at once: in organizations that scan member-published items, a passed security scan comes before the plugin goes live. To get this behavior, choose **Open** for the **Publishing** setting under **Policy** in **Organization settings**.